For Claude to work with folders, applications, or MCP servers on a member's own machine, the member links that computer through the Claude desktop app. Linking is optional, and what it allows falls under the Enterprise organization's Computer access and device policies. This is how local access fits into the new unified Claude experience, the combination of chat and Cowork that admins see as Chat and Cowork unified.